Asked by a trustee how anyone can tell that a campus AI program is paying off, an administrator might want examples more tangible than login counts. Jeff Rubin, Syracuse University's Senior Vice President and Chief Digital Officer, offered three for the school's Claude rollout, one each from teaching, finance and fundraising. In Anthropic's case study he said: "When a professor redesigns an exam and scores jump 12 points, when a budget officer finishes in minutes what used to take hours, when a dean pulls a donor report that used to take two weeks; that's when you know it's working." The 12-point jump matches his own course, where scores rose after he replaced a multiple-choice practice exam with typed answers that Claude grades.